**For what reasons can Anthropic personnel open our Claude API content? Is the list open-ended?**

The purposes are limited to two: safety review and incident response. Anthropic personnel access customer content only under defined conditions, and human access occurs only under a published reason code.

Access Transparency is the feature designed to make that access visible to you. With it enabled for your organization, each human view of your retained covered content (eligible prompts and responses from the Claude Messages API or Claude Code sessions) by an Anthropic employee writes an `anthropic_access` activity to your Compliance API Activity Feed. The feature is available to eligible customers.